Will making the thinking setting explicit disturb caching? A developer who adds it to Messages API requests for Claude Haiku 5.5, or for another model that already uses adaptive thinking by default, changes nothing in either caching or behavior. The request is treated the same as one with the `thinking` field left out. This holds for the value below, and only on models that think by default:

```json
{"type": "adaptive"}
```